Fuel iX is a proprietary generative AI platform built by TELUS, the Canadian communications technology company. TELUS created it rather than simply adopting publicly available AI tools when generative AI first came to market. Its design follows a "choice-first" philosophy: team members get a secure and flexible environment where they can pick among AI models for different tasks, and Anthropic's Claude models are among the options.